A greenhouse control app rarely needs its weather function, so the developer wants it out of the model's view until a grower asks. The first idea is to send only the function's name and keep the schema on the app's server.

That shortcut doesn't fit Claude Platform's tool search tool, available on Claude 4.5 and later models. The flag `defer_loading: true` keeps a tool out of Claude's initial context until Claude discovers it through search, but the complete definition must still appear in the `tools` array of every request. The API needs it server-side to run the search and load the match.

```json
{
  "name": "get_weather",
  "description": "Get current weather for a location",
  "input_schema": {
    "type": "object",
    "properties": {
      "location": { "type": "string" },
      "unit": { "type": "string", "enum": ["celsius", "fahrenheit"] }
    },
    "required": ["location"]
  },
  "defer_loading": true
}
```

A search entry such as `tool_search_tool_regex_20251119` belongs in the same array.